**Q: I'm testing a host that Claude Desktop rejected by running ssh in my terminal, and it asks whether I want to continue connecting. I always type yes. Fine here too?**

Not automatically. Along with that question, `ssh` shows a fingerprint of the host key that was presented. Compare it with the real fingerprint of the machine that `ssh` names, which may be a jump host between you and the remote machine.

Answer `yes` only when the two fingerprints match. If they differ, don't connect. The same rule holds when you have no way to check the fingerprint: don't connect. After `ssh` accepts a key that you verified, retry the SSH session in Claude Desktop.